**Q: New hire here. A coworker mentioned "the company's Claude plugins." Where do those actually come from? Are they like the ones I add myself?**

They take a different route. A Claude plugin is a group of files that teaches Claude how to do a specific job, such as following a team's workflow. When your organization distributes plugins, they usually come from a private marketplace, and your organization's admin is the one who manages it. The admin can make a plugin available for you to install or have it installed by default.

Plugins you add on your own, in Claude on the web or in Claude Desktop, are saved to your account and follow you to Claude Code.